**One claim, one policy: tool design that keeps Claude's context lean**

When Claude handles a single insurance claim, a tool that returns every policy on file floods the context with records unrelated to the task, and each one is billed as input on the Claude API. A tool that takes the claim's identifier and returns the matching policy avoids this: `get_policy(claim_id)` instead of `get_all_policies()`. Tools of the first kind are narrow accessors. Where a tool has to list things, give it `limit`, `fields` and `date_range` parameters so that each call can be scoped.